**Q: I keep seeing "chaining" come up in discussions about building apps on the Claude API. What does it actually mean?**

A chaining workflow is a pattern for building with Claude in which you break one large, complex task into smaller subtasks that run in sequence. You don't ask Claude to do everything at once. You split the work into focused steps, and each step builds on the ones before it.

Suppose you want a script for a short video. One request asks Claude to select the most interesting topic from a list, the next asks it to research that topic, and a third asks it to write the script. Those three requests together form the chain.